**Shrinking a long conversation in an Agent SDK session**

An agent built on the Claude Agent SDK accumulates history as it works, and at some point you may want less of it without losing what matters. Summarizing the older messages while keeping the important context achieves that. The process is called compaction, and you request it by starting a prompt with `/compact`. One precondition applies: a conversation has to exist first, with enough earlier messages to produce a summary from.